An orchard-planning agent on `claude-opus-5-6` works through soil tables and frost dates under a fixed token allowance. When the transcript gets long, the developer's Python code swaps the early messages for a short summary, and the allowance then starts over from the full amount.

That allowance is a task budget, a beta Claude API feature (header `task-budgets-2026-03-13`) that gives Claude an advisory token countdown for an agentic loop. Once application code summarizes or rewrites the history, the server has no memory of what was spent before that point, so the countdown resets to `total`. The optional `remaining` field carries it forward. Send it on the next request and on every one after:

```python
# tokens_removed: usage of messages removed from the history, tracked client-side
output_config = {
    "task_budget": {
        "type": "tokens",
        "total": 64000,
        "remaining": 64000 - tokens_removed,
    },
}
```

Server-side compaction is different: it does not reset the budget during a turn.